A systems administrator blocks the default plugin catalog in his central policy and tests it on his own laptop. A week later, freshly issued machines have the catalog registered, even though the policy is correct.

The cause is timing. Claude Code registers the official marketplace, `claude-plugins-official`, the first time a developer starts an interactive terminal session. That can happen before the developer signs in to Claude apps gateway, when no gateway policy has arrived. To cover the first start, he delivers the blocking setting in two places: client-side managed settings on the device, and the gateway policy's `cli` or `code` block. The setting can be a `strictKnownMarketplaces` allowlist that omits the marketplace, a `blockedMarketplaces` entry that names it, or `CLAUDE_CODE_DISABLE_OFFICIAL_MARKETPLACE_AUTOINSTALL` set to `"1"` in the managed `env` block.